**Which OAuth endpoints does Anthropic's back end call directly when we use an MCP tunnel on Claude Platform? Our auth server filters by source IP and I'd like to leave that list alone.**

It calls `/token`, `/register` and the discovery endpoints. When your source-IP allowlist blocks Anthropic's back end from those, the OAuth flow fails. Allowlisting Anthropic's egress ranges is one remedy, but you can leave the list unchanged by splitting the traffic. The backend-to-backend calls (`/token`, `/register` and the discovery documents) go through the tunnel, and the browser-facing `/authorize` endpoint remains on your existing public hostname, where the user's browser requests it. MCP tunnels on Claude Platform are in research preview.